Marco maintains the onboarding backend of a sales agency. He wants one function call that creates a Zoom account and only finishes when Zoom reports that the person activated it, with a cutoff if that report never comes.

The Zoom plugin's webhook pattern, `createUserAndWait`, does this by parking a promise until a webhook (a request Zoom sends to his server) arrives:

```javascript
const pendingUsers = new Map();

async function createUserAndWait(userInfo, accessToken) {
  const user = await createUser(userInfo, accessToken);
  return new Promise((resolve, reject) => {
    const timeout = setTimeout(() => {
      pendingUsers.delete(user.id);
      reject(new Error(`User ${user.id} activation timeout`));
    }, 300000); // 5 minute timeout
    pendingUsers.set(user.id, { resolve, reject, timeout, user });
  });
}
```

After `createUser` makes the account, the `pendingUsers` Map stores `resolve`, `reject`, the timeout and the user under the user ID, so a webhook handler can find them later. If no webhook fires within 300000 ms, the entry is deleted and the promise rejects with an activation-timeout error.